A game studio's build-notification service won't compile. The developer wrote a single wildcard import, `com.anthropic.models.beta.vaults.*`, and the compiler finds the class for creating a credential store but none of the classes for the logins inside it.

The Claude Managed Agents (beta) Java SDK splits these across two packages. `VaultCreateParams`, which creates a vault (a store for MCP server credentials), is in `com.anthropic.models.beta.vaults`. The credential classes are one level deeper, in `com.anthropic.models.beta.vaults.credentials`, and a Java wildcard doesn't reach into subpackages. That package holds `CredentialCreateParams`, `CredentialUpdateParams` and the `BetaManagedAgentsMcpOAuth*` parameter classes:

```java
import com.anthropic.models.beta.vaults.VaultCreateParams;
import com.anthropic.models.beta.vaults.credentials.BetaManagedAgentsMcpOAuthCreateParams;
import com.anthropic.models.beta.vaults.credentials.BetaManagedAgentsMcpOAuthRefreshParams;
import com.anthropic.models.beta.vaults.credentials.BetaManagedAgentsMcpOAuthRefreshUpdateParams;
import com.anthropic.models.beta.vaults.credentials.BetaManagedAgentsMcpOAuthUpdateParams;
import com.anthropic.models.beta.vaults.credentials.CredentialCreateParams;
import com.anthropic.models.beta.vaults.credentials.CredentialUpdateParams;
```

With these imports the service can create vaults, add OAuth credentials and rotate them.